**An enforced IP allowlist may not be emptied**

While an organization's IP allowlist is enforced, the Claude API's beta IP Allowlist does not let that list of IP ranges be empty. An organization that runs into this rule can either put a range in the list or switch enforcement off beforehand. The API reports the problem with HTTP status 400 and this code:

```
error_code: "ip_allowlist_cannot_remove_last_range"
```